**What is inside `:"agent.message"`? (Ruby SDK, Claude Managed Agents beta)**

`:"agent.message"` is the event type under which the agent's written output arrives on a session's event stream. The text lives in `event.content`, a collection of content blocks, and each block's `text` holds a piece of it. Iterating over the blocks and printing them displays the message. The type is a Symbol in Ruby, so the pattern needs its colon.

```ruby
stream.each do |event|
  case event.type
  in :"agent.message"
    event.content.each { |block| print block.text }
  else
    # not agent text
  end
end
```

Here `stream` comes from `client.beta.sessions.events.stream_events(session.id)`.